Before quoting a client, a freelancer building a genealogy-letter transcription app asks her coding assistant for Claude API prices. The assistant answers from the claude-api skill's language-specific files and adds that its attempt to fetch live documentation failed. Can the numbers go into the quote?

They should be verified first. Those files are cached copies and may be outdated. The current Claude Platform documentation lives on platform.claude.com and in the Anthropic SDK repositories on GitHub.

The recommended route is the Claude Platform docs MCP server, with its `search_docs` and `get_doc` tools. Without it, a web fetch tool or `curl` works, and docs URLs ending in `.md` return Markdown:

```bash
curl https://platform.claude.com/docs/en/about-claude/pricing.md
```

When a fetch fails, cached content is the fallback, with the cache date noted, a warning that the data may be outdated, and a suggestion to check platform.claude.com or GitHub directly.